Before trimming a long desktop automation conversation, a developer should ask whether the Claude model in use has preserved thinking. If it does not, deleting older screenshots (pruning) is the advised way to keep the computer use history manageable. If it does, deletion has a side effect: later thinking becomes invalid. For those models the Claude API feature to reach for is on-demand compaction, currently a beta.